**Q: If we run Claude Desktop on a third-party provider, conversations never reach Anthropic, right?**

Not necessarily. In Claude Desktop on third-party (3P), which routes inference through a provider you configure, the degree of separation from Anthropic depends on which provider you pick.

- **Google Cloud's Agent Platform and Amazon Bedrock:** the cloud provider processes conversation data in the regions your configuration allows.
- **Microsoft Foundry:** Anthropic operates the Claude models, and data residency depends on the Foundry deployment type.
- **The Claude API, Claude Platform on AWS, and Claude Models on Google Cloud (Anthropic managed):** conversations are sent to Anthropic.

Watch the similar names. Amazon Bedrock and Claude Platform on AWS are treated differently, and so are the two Google Cloud options. Review data handling and residency for each provider before choosing one.